**Found a release-blocking defect in the MCP spec during hard freeze. Do I need to write a new SEP and find a sponsor?**

No separate SEP (MCP proposal), SEP sponsor, or meeting presentation is required. Under SEP-3398, the Model Context Protocol (MCP) process proposal accepted on 2026-10-14, the primary release manager coordinates each exception to hard freeze, which starts 1 month before release, through the normal PR workflow. The first step confirms that the change meets the emergency criteria and documents the qualifying defect, why it cannot wait, the smallest proposed correction, and its effect on SDKs and release artifacts. The primary release manager then opens a recorded vote on the corrective PR to the full Core Maintainer group.